The "Prompt evaluation" module is the second part of the Claude Academy course "Claude on Google Cloud". After an introductory lesson of the same name, it walks through a typical eval (evaluation) workflow, generating test datasets and running the eval. It then covers two approaches to grading, model based grading and code based grading, and closes with the "Quiz on prompt evaluation".